**Operations checklist: Claude Managed Agents resources under the Anthropic Terraform provider**

Use this list for changes where a Terraform run does more, or less, than its operator may expect. Resources with `beta` in their names are beta.

**Releasing an agent change to a deployment**
- Check how the `anthropic_beta_deployment` names its agent. The form below moves the deployment to the new version in the apply that changes the agent.

```hcl
agent = { agent = { id = anthropic_beta_agent.reporter.id, version = anthropic_beta_agent.reporter.version } }
```

- If `version` is absent, expect the deployment to remain on its current version.
- Note that Claude Platform on AWS doesn't include `anthropic_beta_deployment` among its usable resources.

**Archiving or deleting an environment or a vault**
- Look for deployments that depend on it. A run that fails for this reason can't be fixed by retrying, so the API pauses the deployment.
- Confirm through the read-only `status` (`paused`) and `paused_reason`.
- Fix the cause, then unpause the deployment yourself, because Terraform leaves it paused.

**Renaming a skill**
- Treat a new `display_name`, or a new `name` in `SKILL.md`, as a replacement of the `anthropic_skill`. All of its versions are deleted.
- Turn off `deletion_protection`, the setting that blocks destroying or replacing a resource, in an earlier apply.

**Tearing down memory stores**
- Ask whether anyone archived a store. Terraform drops an archived store from its management, so a successful `terraform destroy` leaves the store and its remaining documents in place.
- Finish through the API: list stores with `include_archived`, take the ID, and delete the store.